The Zoom QSS API, as documented in the QSS reference file (`qss.md`) of the partner-built Zoom plugin for Claude, is served from the base URL `https://api.zoom.us/v2`. The same file names https://developers.zoom.us/api-hub/qss/methods/endpoints.json as the canonical OpenAPI JSON for this product area. Endpoint paths in the reference, such as `/videosdk/sessions/{sessionId}/users/qos_summary`, are written without the base URL.